The `--service-account` flag of `gcloud run deploy` attaches a dedicated Google service account to a Cloud Run service:

```bash
gcloud run deploy my-service \
  --service-account inference-worker@my-project.iam.gserviceaccount.com
```

For Workload Identity Federation (WIF) to the Claude API, where a Google identity token is exchanged for a Claude API access token, this attachment is all that needs doing on the Google side for standard compute (Cloud Run, Cloud Functions, App Engine, Compute Engine). Google issues identity tokens automatically to any workload that has an attached service account.